The TypeScript platform packages and the additional C# packages of the Claude API SDKs each change license, from MIT to the Apache License, Version 2.0, in their own 1.0.0 releases.

- TypeScript: `@anthropic-ai/bedrock-sdk`, `@anthropic-ai/vertex-sdk`, `@anthropic-ai/foundry-sdk`, `@anthropic-ai/aws-sdk`, and `@anthropic-ai/google-cloud-sdk`
- C#: `Anthropic.Bedrock`, `Anthropic.Vertex`, `Anthropic.Foundry`, `Anthropic.Aws`, `Anthropic.GoogleCloud`, and `Anthropic.Mcp`

This is part of the relicensing that comes with Claude API version `2026-10-21`. It needs no code changes, and versions of these packages before 1.0.0 stay under MIT.